A kayak-rental app's Python return route raises a bare `Exception` for everything, so a suspicious visit looks the same as a failed server call. Anthropic's sample handler for Linked billing (beta, customer-paid Claude API usage) separates them. This excerpt omits the `httpx2.post` to `https://auth.claude.com/v1/oauth/token` that produces `response`:

```python
if not secrets.compare_digest(params.get("state", "").encode(), state.encode()):
    raise ValueError("state does not match")
if params.get("iss") != "https://identity.anthropic.com/users":
    raise ValueError("iss does not match")
if "error" in params:
    raise PermissionError(params["error"])

# code exchange happens here

if not response.is_success:
    raise RuntimeError(f"Exchange failed: {response.status_code} {response.text}")
return response.json()
```

`params` holds the callback's parameters, and `state` is the value stored before approval. `ValueError` means a `state` or `iss` mismatch, `PermissionError` means the callback carried an `error`, and `RuntimeError` means the exchange response wasn't successful. On success, the returned JSON holds `connection_id` and the tokens.